**I'm new to this. My app's responses contain SVG markup in code fences. Do I need to write code that extracts it into files so reviewers can view it?**

With the full report viewer for Claude API eval hill-climbing, you don't. When an assistant turn's `content` in a trace includes a fenced block tagged `html`, `svg` or `json`, the viewer adds a "> Render" toggle to it automatically. Your runner writes nothing beyond the conversation trace it already saves. Two conditions apply. The toggle is suppressed on any turn that also carries an `attachments` list, and the lite report doesn't render these blocks at all, since it only links to trace files.